In Fatima's travel-planning team, the lead agent sends a date change to a worker that has already finished, and nothing tells the lead that the note went unread. The Claude Cookbook recipe "Multi-agent teams under latency pressure and budgets" handles this in Python with `Hub.post`, a method on the `Hub` object that holds one run's inboxes, events and statuses:

```python
def post(self, sender: str, recipients: list[str], content: str) -> list[str]:
    delivered = []
    for rid in recipients:
        if self.status.get(rid) in ("active", "waiting"):  # a finished agent reads nothing
            self.inbox[rid].append({"from": sender, "content": content})
            self.event[rid].set()
            delivered.append(rid)
    return delivered
```

Only agents whose status is "active" or "waiting" get the message, because a finished agent reads nothing. The return value lists the recipients that actually received it. The recipe's `send_message` handler compares that list with the requested ids and reports the missing ones to the sender as "not running".